**Reading an `allowed_hosts` list: what each entry does and does not buy**

In Claude Managed Agents (beta), a cloud environment with `limited` networking names its reachable hosts in `allowed_hosts`. The `networking` value below comes from an agent that summarizes vendor changelogs with the `web_search` and `web_fetch` tools.

```json
{
  "type": "limited",
  "allowed_hosts": ["changelog.example.com", "docs.example.org"]
}
```

**The entries serve the web tools.** With `limited` networking, `allowed_hosts` applies to `web_search` and `web_fetch` too. An agent that uses only those tools has no need for `unrestricted` networking as long as its sites can be listed, and here they can.

**Directing search takes a second list.** To make `web_search` search these two sites, the developer also enters them in that tool's `allowed_domains` setting. The sites then appear once on the environment and once on the tool.

**The entries are not private to the tools.** Adding `docs.example.org` so that `web_fetch` can read it opens the same host to code running in the sandbox.

**One possible addition has extra rules.** Suppose someone proposes a third entry, `api.anthropic.com`. Code in the `limited` sandbox could then call the Claude API, yet some of those calls would be rejected. Two things determine the outcome: what the call does, and which organization owns the key that it uses. The date matters as well, since the API rejects fewer of these calls before December 14, 2026. The entry also does not license giving the agent a Claude API key or access token, which should be withheld in every environment, even when a vault would hold it.